"Describe your audience" was once a useful habit, but Anthropic said in August 2026 that it mattered less with the newest models at that time: a user no longer had to say a task was for "colleagues working in legal," since Claude would ask when a high-quality output required it. Because features change too quickly to give lasting fluency, Anthropic's educators moved toward durable mindsets such as "verify in proportion to the stakes" and "today's AI is the worst AI you'll ever use." Claude Academy's curriculum is built from a set of such mindsets.